**How do I check that nothing was deleted from our Access Transparency log since yesterday's run?**

Prove that the transparency log (beta) is append-only by comparing the new checkpoint with the one you saved. A checkpoint is a signed statement that gives the log's tree size and Merkle root hash. After its origin line and signatures pass, compare sizes:

| New tree size | What to do |
| --- | --- |
| Smaller than saved | Fail |
| Equal to saved | Require identical root hashes |
| Larger than saved | Verify the RFC 9162 consistency proof |

In the larger case, the proof runs from your saved size and root hash to the new size and root hash. The Compliance API returns it together with the latest checkpoint when you request a proof from your saved size.